`ant auth print-credentials` renews your Claude API access token as part of its work. Whenever the `ant` CLI command runs, it first renews a token that has expired or is about to expire. Renewal can fail, and the command then warns you that it couldn't renew the token. The remedy is a fresh sign-in:

```bash
ant auth login
```